**Thinking blocks on Claude Sonnet 5.5 after thinking was turned off**

Responses from Claude Sonnet 5.5 can contain thinking blocks even with up-front thinking off. They hold the brief updates the model writes between tool calls, not thinking done before the response. This is the behavior of `thinking: {"type": "between_tools"}`, the Claude API setting for turning thinking off on that model, used with effort no higher than `high`. Sending `{"type": "disabled"}` to Claude Sonnet 5.5 is rejected, with a message that names `between_tools` as the value to send.